**Q: I'm new to Terraform and just opened `examples/gateway/aws/terraform` in anthropics/claude-code. What is each file for, and which one do I edit?**

A: The Claude apps gateway AWS module has five files:

- `versions.tf` pins the providers, which are aws and random.
- `variables.tf` declares all inputs, with defaults that match those of the example's `setup.sh` script.
- `main.tf` defines the resources.
- `outputs.tf` reports the ALB DNS name and zone ID, the image, the roles and the DB endpoint.
- `terraform.tfvars.example` is the template for your own values.

The last one is where you start. Copy it to `terraform.tfvars` and edit the copy:

```bash
cp terraform.tfvars.example terraform.tfvars
```